An on-call engineer, Rafael, sees uploads to the Claude API failing with status 400. His logs record only the status number, so every failure looks identical.

The Upload File endpoint, `POST /v1/files`, identifies its specific errors through `error.details.error_code` in the response body. Five codes come with HTTP status 400:

- `claude_code_key_creator_not_member`
- `cmek_key_disabled`
- `cmek_key_network_blocked`
- `organization_on_hold`
- `storage_quota_exceeded`

Rafael updates his logging to parse the response body and record that field, which lets him tell, for example, `storage_quota_exceeded` from `organization_on_hold`. His handler also keeps a fallback branch, since this endpoint, like any method, can return the API's general HTTP errors as well.